**The Managed settings (remote) row in Claude Code's `/status`**

**Managed settings (remote)** is a `/status` row that Claude Code shows only if it has something to report about the settings it gets from the Enterprise Admin Console. The row gives the cause of any problem and names the settings in the organization's JSON that Claude Code ignored. It also names which command-running settings Claude Code took from that JSON, and it says when **Allow local MCP servers** is off. If it reports that the organization's connection (its provider or gateway) `isn't used`, it names the cause.